# Four ledgers compared in the business-pulse skill

The business-pulse skill in Anthropic's Small Business plugin fills its Cash & Finance section from whichever accounting ledger is connected. It ranks none above another: MYOB, NetSuite, QuickBooks, Xero and Zoho Books are peers, and amounts and thresholds use the business's own currency. The table compares the tools mapped for the four ledgers other than QuickBooks. P&L stands for profit and loss.

| Ledger | Cash / bank balance | Revenue and P&L | Receivables |
|---|---|---|---|
| Xero | `get_cash_position` | `get_profit_and_loss` | `get_aged_receivables` |
| NetSuite | `ns_runReport` / `ns_runCustomSuiteQL` | `ns_runReport` / `ns_runCustomSuiteQL` | `ns_runReport` / `ns_runCustomSuiteQL` |
| MYOB | None | `myob_get_profit_loss` | `myob_get_outstanding_customer_balances` |
| Zoho Books | `list_bank_accounts` | `list_invoices` (invoiced revenue only) | `list_invoices` |

Cash is where the ledgers diverge most. The skill states that no cash balance exists in MYOB, so the cash line reads "not available from MYOB". Zoho Books yields a current figure: the call is filtered with `filter_by=Status.Active`, and `current_balance` is summed across bank and cash accounts, with `bcy_balance` giving the same figure in base currency. Because Zoho Books has no history endpoint, a week-over-week change depends on the figure stored from the prior pulse and is omitted without it.

Two ledgers carry an extra instruction. With MYOB, the financial year has to be resolved through `myob_get_financial_year_dates` before the profit-and-loss call. With Xero, `get_aged_receivables` covers receivables, aging and overdue invoices, and the skill says not to call `get_contacts_and_receivables`, which is deprecated in the Xero server.